**The /design command and docs in Claude Code**

The `/design` command in Claude Code is how you make a design with Claude Design from a coding session:

```
/design
```

Claude Code can also make docs, which you get by asking for one. On desktop, the doc opens in the side panel. In the terminal, Claude gives you a link that opens the doc on the web. Artifacts, which include designs and documents, are available in Claude Code on every plan that includes it.